**Gate 1 and Gate 2 compared in the `inspection-to-capa` skill**

The `inspection-to-capa` skill in Anthropic's Claude for Manufacturing plugin carries a nonconformance report (NCR) through to an 8D, the eight-discipline corrective-action report, in seven steps. It has two approval gates.

| | Gate 1 | Gate 2 |
|---|---|---|
| Position | After step 2 | After step 7 |
| Under review | The draft NCR | The redaction diff for the customer pack |
| What it holds back | Step 4 | Anything customer-facing |

At Gate 1 the chain states that it has paused, and the quality owner confirms the finding, the cited requirement, the suspect scope and the containment plan. An NCR with no citation is not ready, but the citation is not the gate. Repairing it leaves the chain paused until the owner confirms.

Gate 2 concerns what is taken out. The internal 8D holds cost data, other customers' names, supplier identity and internal process detail, none of which may reach the customer version. Redaction appears as a diff that someone can review and never operates as a silent filter. A recurrence is kept in, because the skill regards its removal as "misrepresentation, not redaction."

The 8D itself, drafted at step 6, also leaves room for people. D1 to D5 and D7 are filled from the evidence, while D6 and D8 remain empty structured placeholders, since they need a real-world outcome and a human signature.

Review depends on documents being visible, so the skill tells Claude to print each one in full in the reply: a document that exists only on disk has been neither seen nor checked. An extra copy in Word or Excel is allowed, `.txt` never is, and a file cannot replace the reply. The name on an approval is asked for and never taken from the account.